**Q: I saw a plugin simply called "Marketing" in the Claude marketplace. What's it actually for?**

A: The Marketing plugin, listed in the Claude plugin marketplace at claude.com, is for creating content, planning campaigns and analyzing performance across marketing channels. Its scope falls into five areas: content creation, campaign planning, brand voice management, competitive analysis and performance reporting. The listing describes the same ground in terms of tasks, saying the plugin helps you maintain brand voice consistency, track competitors and report on what's working. You reach much of this through slash commands, for example /draft-content for writing copy, /campaign-plan for planning, /brand-review for checking voice, /competitive-brief for competitor positioning and /performance-report for results.